**Finding the point where a multi-session job went wrong**

On day four of building a telescope-scheduling service, the booking logic breaks, and the developer cannot tell which of Claude's sessions caused it. Each session began with an empty context window, so Claude has no recollection of earlier edits either.

Git covers both gaps. Its log shows what has been done, and its commits are checkpoints that can be restored. Claude's latest models perform especially well when they use git to track state across multiple sessions, so the developer keeps the project in a repository and opens every new window with this instruction:

```text
Review progress.txt, tests.json, and the git logs.
```

Here `progress.txt` holds freeform progress notes and `tests.json` records the status of each test in structured form. Claude reads all three to see where the work stands, and a known-good commit is available if a change has to be undone.